An unfamiliar unit shows up when a solar installer's bookkeeper reconciles cloud charges. The company's quoting agent runs on Claude Platform on AWS, and she expected one line for tokens and another for hours.

The agent is built on Claude Managed Agents, which charges for two things: the tokens a session consumes and its session runtime. On Claude Platform on AWS, both kinds of charge convert to Claude Consumption Units at the standard rate, so that is the unit she must reconcile against. Claude Models on Google Cloud (Anthropic managed) also bills usage in Claude Consumption Units, so a move there would bring the same unit. Amazon Bedrock is a separate case: AWS bills Claude Managed Agents usage there, and Anthropic's listed Managed Agents rates don't apply.